A technical writer, Rafael, is composing a request in Claude Code when a list of commands appears after he types a slash and two letters mid-sentence. He hesitates over `Enter`, worried it will swap his text for the first suggestion.

Rafael is using fullscreen rendering, one of Claude Code's two renderers. There, mid-prompt command matches open as a list while he types, and no row is highlighted. Because nothing is selected, `Enter` still sends the prompt exactly as he wrote it.

Taking a suggestion is a deliberate step. `Tab` inserts the top match. For a different one, he moves to its row with the arrow keys and presses `Enter`. Inserting a name mid-prompt doesn't make Claude Code run it, since Claude Code runs a command itself only when the command starts the message.